One of a bike shop's connected tools stops responding on the morning its weekly numbers are due. The owner wonders whether the whole report will simply fail to appear.

The report-pack skill in Anthropic's Small Business plugin says it must still arrive. A scheduled run happens whether or not every connector is healthy, and the instruction to Claude is never to skip a scheduled delivery because data was incomplete.

When a source is down, `report-builder`, the skill that produces the report, marks the affected metric "n/a" and names the source. The pack then ships with that gap showing.

The skill's reasoning is that a pack with one gap and a note is useful. A silent Monday, by contrast, reads as the plugin being broken, and the owner stops expecting the report.